Helena consults for three clients. One has an account directly with Anthropic, another runs on Amazon's cloud, and the third uses Google's. She would like one way to run an AI coding step in each client's GitHub workflows without finding a different tool per client.

The Claude Code base action in anthropics/claude-code-action has a provider-agnostic design, meaning that it isn't tied to a single provider. It supports the Anthropic API, AWS Bedrock and Google Vertex AI.

What differs between Helena's clients is the input that she sets. The Anthropic API is the default and requires an API key through `anthropic_api_key`. Setting `use_bedrock: true` selects AWS Bedrock, and `use_vertex: true` selects Google Vertex AI, and both of those use OIDC authentication. The same action therefore serves all three setups.